A shipping company classifies thousands of carrier emails a day through the Claude API and wants each request to cost less at the same accuracy. The engineer's plan is to try ideas in whatever order they come up.

When reducing cost is itself the goal of `/claude-api hillclimb`, and not just a spending ceiling on the loop, the goal is recorded in `_state.json`:

```json
"goal": {"target": "cost_usd", "direction": "lower", "hold": ["accuracy"]}
```

The loop then narrows to cost and searches levers in a set order:

1. caching health
2. prompt audit
3. a model × effort staircase walk
4. a prompt climb on the frozen model
5. a down-left re-probe
6. a registered joint confirm

It also uses pre-registered adoption gates and cost-specific stopping rules. The engineer thus checks caching first, and climbs on the prompt only after the model is fixed.